For a call-center coaching vendor, clients pay for every Claude request; Anthropic set the vendor's organization up so that it can't pay for any itself. An engineer tries to score a week of call transcripts in one bulk submission. It fails at creation, and the handler finds nothing in the response to match against its list of codes.

This is expected in linked billing, the Claude Platform OAuth beta for charging Claude API requests to a customer's Claude organization. Once Anthropic limits an organization to billing customers, Message Batches is closed to it. Creating a batch returns `403 permission_error` with no error code.

The usual remedy for batch errors, sending the request billed to you, doesn't work for such an organization. Score the transcripts outside Message Batches, as requests that the client pays for. The beta's endpoints and behavior can change.